A contractor joins a language migration just after its planning stage and needs to find the rules, the file ordering and the list of work. The project uses Anthropic's Claude Code Migration Kit, whose `CLAUDE.md` fixes a path for each artifact.

Step 1, "create the map and the rules," produces three of them. The rulebook lives at `migration/RULEBOOK.md` and is copied from `templates/`. The gap inventory lives at `migration/inventory.tsv` and comes from prompt 02. The work manifest lives at `migration/manifest.tsv`; it is made by prompt 01's closing action through `scripts/make_manifest.py`, and it becomes the input to Step 3, where everything is translated.

The dependency map sits in `migration/depmap/` and is created by the `scripts/depmap_*` scripts. That directory holds `edges.tsv`, `order.txt` and `cycles.txt`.